Guardrails 3 and 5 each close off a topic for the Acme Insurance chatbot, Anthropic's Python customer support example for the Claude API. Both belong to `ADDITIONAL_GUARDRAILS`, the string of five numbered conduct rules in the prompt. Number 3 concerns guesses about what the company will offer or do later, and number 5 concerns what rival companies sell. Their wording is:

```text
3. Do not speculate about future product offerings or company plans.
5. Do not mention any competitor's products or services.
```